Firewall rules between a server and its workers can be written in one direction for self-hosted Claude Managed Agents. Workers open connections to the server, as your applications do, and the server opens none toward a worker. No remote-access path for Anthropic belongs in the plan either. The server and its log are out of Anthropic's remote reach, and no credential that the server accepts was issued by Anthropic or is in its possession.